The web fetch tool was announced in an update dated September 10, 2025, which Anthropic added to its May 7, 2025 post "Introducing web search on the Anthropic API." The update told developers that they could now add the web fetch tool to their API requests. With the tool added, Anthropic said, Claude would fetch and analyze content from any webpage URL.